Five IAM roles power a crossword-clue generator, and its developer is tempted to cover them all with one wildcard when granting access to Claude. On a closer look, only the clue-writing role calls the Claude API. The other four resize images and send email.

In Workload Identity Federation, a federation rule's `subject_prefix` is matched against the role ARN in the AWS STS token. A broad value looks like this:

```json
"subject_prefix": "arn:aws:iam::123456789012:role/*"
```

Broadening is appropriate only if multiple IAM roles should map to the same Anthropic service account. That is not the case here, so the rule should match the exact role ARN:

```json
"subject_prefix": "arn:aws:iam::123456789012:role/inference-worker"
```

The general guidance is to be as specific as the workload allows. The developer puts the clue-writing role's own ARN in that field and leaves the other roles unmatched.